**Q: Slow-command reminder for Claude Opus 5.6: when to send, how often, and do I strip it out afterward?**

The reminder is a system message, beginning "One of your commands was slow," that asks Claude Opus 5.6 to make tests, builds, and scripts finish sooner. Three rules govern its delivery:

- **Trigger:** send it whenever a command takes longer than 15 seconds.
- **Frequency:** send it no more than once per minute.
- **Retention:** leave every reminder you sent in the conversation history.

So a 10-second command triggers nothing, while a 40-second test run does. If two commands pass the 15-second mark within the same minute, only one reminder goes out. Don't remove earlier reminders when you send a new one.